**Matching tools from a plugin's MCP server in Claude Code hooks**

Suppose a plugin called `my-plugin` ships an MCP server with the key `db`, and a hook whose matcher uses only `db` as the server segment never runs. Plugin-bundled servers get a scoped segment that carries the plugin name as well. The `query` tool appears as `mcp__plugin_my-plugin_db__query`, and `mcp__plugin_my-plugin_db__.*` selects the whole server. Both the `matcher` and a handler's `if` filter need this scoped form, `mcp__plugin_<plugin-name>_<server-name>__<tool>`.

```json
{ "matcher": "mcp__plugin_my-plugin_db__query" }
```